**Q: My long-running Python agent dies with a stack trace once the conversation gets too big for Claude's context window. How can I make it stop cleanly?**

Wrap the API call and catch `anthropic.BadRequestError`. The agent loop in the Claude Cookbook context engineering notebook does this inside its per-turn loop:

```python
try:
    if betas:
        response = client.beta.messages.create(**kwargs)
    else:
        response = client.messages.create(**kwargs)
except anthropic.BadRequestError as e:
    hit_limit = True
    print(str(e)[:200])
    break
```

The loop treats the exception as an exceeded context window or a similar input-too-large error. It sets `hit_limit`, breaks out instead of crashing, and still returns the messages, notes and token counts gathered so far. Callers can check the `hit_limit` field of the result to see whether the session stopped this way.